The widget mock-up for a ski resort's staff portal has a caption reading "updated ___ ago", and the front-end developer must fill in an honest number. The widget lists recent events from the resort's Claude organization.

Those events come from the Activity Feed of the Compliance API, which has a documented indexing lag: an activity becomes queryable within 1 minute of occurring. However often the widget's backend polls, the most recent minute can still be incomplete, so the caption should allow for that minute on top of the polling interval. If the backend fetches by time window, its upper bound, `created_at.lt`, belongs at least 1 minute in the past.

One category needs a looser promise. Security posture activities can take longer than 1 minute to become queryable, so the caption should not guarantee that figure for them.